**Finding out who can fix a refused safety check in Claude Code**

A Claude Code user working through a gateway, a cloud provider or a self-hosted runner may hit a safety check that gets refused or may be blocked. In that case either the session's error or Claude itself reports what happened and identifies who is able to resolve it. Version 2.1.337 delivered this on December 4, 2026 as an improvement to auto mode.